**180,000 tokens in one place, 23,000 in another**

*Q: Can someone decode this usage object from a Claude Messages API call with threshold compaction (beta, `compact-2026-01-12`)?*

```json
{
  "usage": {
    "input_tokens": 23000,
    "output_tokens": 1000,
    "iterations": [
      { "type": "compaction", "input_tokens": 180000, "output_tokens": 3500 },
      { "type": "message", "input_tokens": 23000, "output_tokens": 1000 }
    ]
  }
}
```

Each entry in `iterations` is one sampling step. The `compaction` step took 180,000 input tokens and produced 3,500 output tokens. The `message` step that followed took 23,000 input tokens and produced 1,000, and as the final iteration it shows the effective context size after compaction.

The top-level fields sum only non-compaction iterations. Here there is just one, so they equal the `message` entry. Total consumed and billed is the sum of both entries: 203,000 input and 4,500 output tokens.